`agent.stream` is the span Office agents export to a custom OpenTelemetry collector for each API call to Claude. It is a child of the turn's root `agent.query` span and has SpanKind CLIENT. Its attributes are `model`, `max_tokens`, `agent.message_count` (messages at stream start), billed `input_tokens` and `output_tokens`, `cache_read_tokens`, `cache_creation_tokens`, `stop_reason` (such as `end_turn`, `tool_use` or `max_tokens`) and `request_id`. That last value is the Anthropic API request-id header, usable for support correlation. The two cache attributes are omitted when the provider's response lacks them.